Halfway through a run, the agent behind a release-notes generator goes quiet. It had just proposed using a tool, and nothing has happened since. The C# client prints messages but ignores other events.

In Claude Managed Agents (beta), a tool call can pause for approval. When a `BetaManagedAgentsAgentToolUseEvent` or `BetaManagedAgentsAgentMcpToolUseEvent` has evaluated permission "ask", the client answers with a `BetaManagedAgentsUserToolConfirmationEventParams` whose `Result` is "allow" or "deny". The MCP event also carries `McpServerName`, which tells the approver which server is involved.

```csharp
Task Confirm(string id, bool allowed) =>
    client.Beta.Sessions.Events.Send(session.ID, new()
    {
        Events = [new BetaManagedAgentsUserToolConfirmationEventParams { ToolUseID = id, Result = allowed ? "allow" : "deny" }],
    });

// For each stream event e:
string? permission = e.EvaluatedPermission?.Raw();
switch (e.Value)
{
    case BetaManagedAgentsAgentToolUseEvent call when permission == "ask":
        await Confirm(call.ID, Approve(call.Name, call.Input));
        break;
    case BetaManagedAgentsAgentMcpToolUseEvent call when permission == "ask":
        await Confirm(call.ID, Approve($"{call.McpServerName}/{call.Name}", call.Input));
        break;
}
```

`Approve` is your own function that returns the decision.